**Q: I opened `references/api.md` in the claude-tag-plugins `pagerduty-api` skill expecting the rate limits and pagination rules. Doesn't that file cover them?**

It doesn't cover them itself. That PagerDuty endpoint reference leaves cross-cutting topics, those that apply across many endpoints, to the skill's SKILL.md. The topics it defers are the `From:` header on mutations, the `{"id","type":"<x>_reference"}` body wrappers, bracket array params together with curl `-g`, pagination and offset caps, rate limits, and the error envelope. It points to operation 5 in SKILL.md, plus the parts titled Pagination, Rate limits and Error handling. The one cross-cutting note that `references/api.md` spells out at its end concerns token types.